**I'm building a Zoom chatbot, and a teammate said there's a grant type meant just for bots. Is that right?**

Your teammate is right. The zoom-oauth skill in the partner-built Zoom plugin for Claude (anthropics/knowledge-work-plugins) calls it Client Authorization and says it is for chatbot message operations only. The app requests a token with the `client_credentials` grant, sending its Base64-encoded Client ID and Client Secret in a Basic header:

```bash
POST https://zoom.us/oauth/token?grant_type=client_credentials

Headers:
Authorization: Basic {Base64(ClientID:ClientSecret)}
```

The response is a bearer token with the `imchat:bot` scope:

```json
{
  "access_token": "eyJ...",
  "token_type": "bearer",
  "expires_in": 3600,
  "scope": "imchat:bot",
  "api_url": "https://api.zoom.us"
}
```